Price, certainty, speed and fit are the criteria that a final round sell-side M&A letter names for evaluating bids. The same letter makes clear what is binding and what is non-binding at that stage, addresses antitrust filing requirements and their timeline under regulatory analysis, and deals with employment agreements, compensation and rollover equity under key personnel terms. All of these belong to the final bid or second round letter as described by process-letter, a skill in the Investment Banking plugin of Anthropic's anthropics/financial-services repository.